The start date in the Quality Register banner is never dropped, according to the live-dashboard rules of the Claude for Manufacturing plugin. Normally the banner says the register tracks nonconformance reports (NCRs) "since" the date of its oldest record. On a fallback run, where the dashboard is not updated and there is no register to read that record from, the wording becomes "since [date unknown: the register was not reachable this run]". The sentence keeps its shape, so the reader learns either the date or why it is missing.